**Q: We run our own sandbox workers. One picked up a job, hit a memory-store mount error, and now the session just shows `idle`. I thought interrupts did nothing to idle sessions, so how do I get a retry?**

Send a `user.interrupt`. In Claude Managed Agents (beta), an interrupt is a no-op against a thread idle with `end_turn` or `budget_reached`, but your situation is an exception. When a session is on a self-hosted environment and its worker failed the work item it claimed, the session sits `idle`, and the interrupt re-queues that work so the next worker claim retries it. In Python:

```python
client.beta.sessions.events.send(
    session.id,
    events=[{"type": "user.interrupt"}],
)
```

Without `session_thread_id`, this interrupt applies to every non-archived thread in the session.